**Q: How do I rotate the signing secret on an MCP webhook without tearing the subscription down?**

Supply the new value on a refresh. Under SEP-3415, the MCP Events Extension proposal created 2026-10-05, calling `events/subscribe` with the same principal, URL, `name` and `arguments` but a new `delivery.secret` replaces the old secret:

```jsonc
"delivery": {
  "mode": "webhook",
  "url": "https://proxy.example.com/hooks/client123",
  "secret": "whsec_<base64-of-24-to-64-random-bytes>",
}
```

The client supplies the secret, which must be `whsec_` followed by the base64 encoding of 24 to 64 random bytes, or the server rejects it with `InvalidParams`. For a short grace window the server SHOULD dual-sign deliveries with the old and new secrets, using Standard Webhooks multi-signature, so that in-flight deliveries verify under either one.